A data engineer is bringing a new reporting agent into staging and doesn't yet know which hosts it needs. Opening all traffic and reading logs afterwards is what she wants to avoid.

The Discover phase of the `openshell-policy` quickstart (anthropics/claude-quickstarts) asks what an agent needs. It applies to Claude Managed Agents in NVIDIA OpenShell sandboxes, bounded by a ceiling, the signed maximum of network access. Proposals are on: a blocked agent proposes a rule, approved only if the policy with that rule still proves inside the ceiling. This is called grow. Promote and shrink then turn what sessions used, and stopped using, into a diff of `policy.yaml` that a person reads and merges. Each step is proved:

```
policy + proposal    ⊆ ceiling   every approval
promoted             ⊆ ceiling   every promotion
shrunk ⊆ previous    ⊆ ceiling   every shrink
```

A shrunk policy must fit inside both the previous policy and the ceiling.